As code owner for a shipping-rates service, Kwabena reruns the tests on every pull request (PR) that Claude helped write, because a comment saying "all passing" doesn't satisfy him.

In Claude Academy's AI-native SDLC playbook, a feedback loop, where Claude verifies its own work, produces evidence that comes from the toolchain. That evidence is the literal output of `make test`, the build log, or the screenshot diff that Claude ran and pasted. It is logged in the session transcript and in the PR's check run, where the reviewer and any later auditor can both see it.

Approval stays with the code owner reviewing the PR, which here is Kwabena. Since the mechanical evidence is already attached, he can concentrate his review on intent and risk.